Earlier Claude models offered a manual mode, extended thinking, that relied on a `budget_tokens` value. With Claude Haiku 5.5, the choice of when to think and for how long sits with the model, and this behavior is active from the first request because it is the default. The developer steers depth with `effort` and Claude Haiku 5.5 works out the rest. Anthropic's name for this mode is adaptive thinking.